**When an Admin API credential cannot manage spend limits**

An organization that cannot retrieve, set or delete spend limits with an Admin API credential can get HTTP status 403 when it calls Delete Spend Limit, the Claude API's beta endpoint `DELETE /v1/organizations/spend_limits/{spend_limit_id}`. To recognize this case, check `error.details.error_code` in the response body. The value that identifies it is `spend_limits_admin_api_writes_not_enabled`, one of two endpoint-specific 403 codes alongside `sandbox_egress_restricted`.